Consuelo, a market researcher, keeps one very long conversation going in the Claude tab of Claude Desktop while she works through hundreds of interview transcripts. Her agency uses a third-party (3P) deployment, and her manager has asked at what length Claude condenses such a conversation and whether a recent update affected the bill.

The answer depends on the model. Claude Desktop v19.39161.1, dated 2026-12-17, changed when Claude summarizes long conversations in the Claude tab with Claude Sonnet 5.5 and Claude Haiku 5.5 on third-party deployments. With those two models, summarization moved to about 467,000 tokens, the units in which conversation length is counted, and the new point costs less.

Consuelo uses Claude Sonnet 5.5, so she can tell her manager to expect a summary near 467,000 tokens. The change named only Claude Sonnet 5.5 and Claude Haiku 5.5.